Troubleshooting a failed call to the Claude Tag API, a beta for Claude Enterprise organizations, follows a short order. If the call goes through the SDK or the `ant` command-line tool, update to the newest version before anything else. Next, read the error body, which has the same shape as other Claude API errors. A status such as `403` or `409` covers several different problems, so look for a code that narrows it down, and fall back on the HTTP status when there is none. That code, when the response has it, sits in `error.details.error_code`.